**My seeding script gets a 409 on its second run**

*I thought creating a memory at the same path would simply replace the old one, like writing a file. Rerunning my Python seeder against a Managed Agents memory store fails instead. Why?*

Creation never overwrites. In Claude Managed Agents memory stores (public beta), `client.beta.memory_stores.memories.create` fails with HTTP `409` and `memory_path_conflict_error` when a memory already occupies the path. Your first run filled those paths, so the second run collides with them. The error includes `conflicting_memory_id`, which identifies the memory sitting at that path. If you do intend to replace its text, pass that ID to `client.beta.memory_stores.memories.update` along with `memory_store_id` and the new `content`.